**Q: We've asked everyone to start Claude Code sessions in plan mode. How can we tell whether it's paying off?**

Claude Academy's AI-native SDLC playbook gives two leading and two lagging indicators for this practice of approving a written plan before Claude writes code. The leading ones are the share of changes that merge from the first implementation pass and the time from plan approval to merged PR, with the data needed for them held in the PR metadata. The lagging ones are rework cycles per change, which also come from PR metadata, and how often the merged diff still matches the committed `plan.md`, the file that holds the approved plan.